**Q: Surely a Canopy story flips to Done automatically once every sub-task is checked off?**

It does not, according to the sub-task scenario in prompts/canopy/BUILD_PLAN.md from the archived anthropics/riv2025-long-horizon-coding-agent-demo repository. The last step reads "Parent story remains in original status", and it comes after all sub-tasks are complete. What changes on the parent is its progress count. The test adds three sub-tasks to the story "Implement checkout flow" and verifies 0/3, then 1/3 after the first is checked off, and 3/3 when all are finished. The scenario also requires that a sub-task has its own issue key and can be expanded inline or opened in detail so that its description can be edited.